Highspot by Seismic is a plugin listed in the Claude marketplace, at claude.com/marketplace/plugins/highspot. Its tagline reads "Search, share content, and take action to win deals." According to the listing, people who add the plugin to Claude can search for content, get answers, see analytics and take action, with personalized guidance coming from Highspot by Seismic.